**Questions about plays nobody outside town has seen**

A community theater keeps decades of programs, cast lists and director's notes. Its volunteer developer wants a Claude-based guide whose answers rest on those papers instead of on whatever a model happens to remember.

Retrieval augmented generation (RAG) fits. The technique joins information retrieval to language model generation so that the text produced is more accurate, more relevant and better grounded in evidence. When a visitor asks about a past production, the matching records are retrieved from the archive and passed into the context window with the question, and the model uses them to guide its reply.

This gives the model access to information beyond its training data, which lowers its reliance on memorization and improves factual accuracy. The benefit depends on the quality and relevance of the archive and of the records retrieved for each question.